**I'm new to the Claude API's analytics endpoints. Could someone give me the smallest curl command for chat project usage so I can check that my setup works?**

This calls Get Chat Project Usage with no query parameters at all:

```bash
curl https://api.anthropic.com/v1/organizations/analytics/apps/chat/projects \
    -H 'anthropic-version: 2026-10-21' \
    -H "Authorization: Bearer $ANTHROPIC_API_KEY"
```

Set the `ANTHROPIC_API_KEY` environment variable first, using a key that has the `read:analytics` scope. The endpoint is available to organizations on a Claude Enterprise plan. All of its query parameters, including `date`, `limit` and `group_by[]`, are optional, so you can add them later once the bare request returns a 200.